Protection against the most expensive tasks was one benefit Anthropic recorded when a frontier Claude model delegated routine search work to cheaper models. Average cost fell to roughly half, and the expensive tail fell further. The benefit did not survive harder material: across the full, harder set the result reversed. A separate test used work too large for any context window, where spend was again about half that of the frontier model working alone, though the score dropped. Both findings describe the orchestrator pattern, in which one frontier model plans and cheaper workers execute.